An estimate of how much a Claude API change will save goes stale if it rests on per-model numbers from before the latest model release, because each release shifts them. The estimate therefore has to start from freshly fetched figures. A developer may find that a measured figure in the claude-api skill's cost guide no longer matches; in that case the fetched value is the correct one. The two places to fetch from are Anthropic's Pricing and Cost Optimization pages.